**I always tell the AI exactly which plot I want. Am I missing something by doing it that way?**

Possibly, and lesson 33 of the Claude Academy course AI Fluency for Scientists (beta) addresses this. The 5-minute lesson, titled "Push the visualization capabilities: ask what it can show you," teaches that AI can make visuals you might not have the time or skills to make yourself, such as detailed 3D renderings, animations and interactive figures. Its key takeaway is that you can't ask for what you don't know is possible. Before telling an AI what to make, ask it what it could make.